# Design note: one agent team, deployed on Amazon Bedrock and elsewhere

**Context.** Our release-notes agent runs on Claude Managed Agents (beta) as a coordinator, an agent that delegates to a roster of other agents in one session. One deployment is on Amazon Bedrock and one is not, and the two need different `multiagent` blocks.

**Amazon Bedrock.** The `multiagent` field accepts a single type there, `coordinator`, and advisor models are not available. A `coordinator` agent hands work only to the agents in its `agents` list and has no way to start a workflow run, so the Bedrock deployment is planned around plain delegation.

```python
bedrock_block = {"type": "coordinator", "agents": [writer.id, editor.id]}
```

**Other platforms.** We use `multiagent_20261001`, which requires the `managed-agents-2026-04-01` beta header. The Python SDK sets that header on `client.beta.agents.*` and `client.beta.sessions.*` calls. This type adds dynamic workflows, in which the agent writes a program that runs many agents in phases.

```python
standard_block = {
    "type": "multiagent_20261001",
    "subagents": {"type": "enabled", "predefined_agents": [writer.id, editor.id]},
    "workflows": {"type": "enabled"},
}
```

These workflows are a setting on the Managed Agents agent. Claude Code has a separate feature with the same name, reached through its `Workflow` tool, and it is unrelated to this block.

**Inference geography.** If any agent on a roster pins `model.inference_geo`, the coordinator and every member must carry the identical value. The only other valid state is no pin on any of them. We leave all pins unset, and a future pin goes on the coordinator, the writer and the editor together.

**Rejected type.** If the API refuses the `multiagent` type, our code surfaces the error and keeps sending the same beta headers.